**Questions and Answers About Artemis**

**What is Artemis?**
It is a North American startup in cybersecurity. Its AI-native protection platform offers real-time detection and automated response to enterprise security teams. Anthropic's case study names the Claude Platform as the product it uses and AWS as the partner. Claude provides the core reasoning of its security agents and is also part of the engineering workflows that build and maintain them.

**What did the CEO say shaped the platform's design?**
Shachar Hirshberg, co-founder and CEO, pointed to three things together: the depth of Claude's reasoning capability, Anthropic's commitment to safety, and the enterprise trust of Amazon Bedrock. He called the combination "a fundamental piece" in how the platform was designed.

**Is one customer's data visible to another, or used for training?**
No. Every customer runs in a SOC2-compliant dedicated single-tenant environment. Data is never shared across tenants, and it is never used to train models.

**How long does setup take?**
The case study puts integration at less than an hour. Environment-specific intelligence starts arriving within minutes of connecting the first data source. The case study separately lists environment-specific intelligence within 24 hours of initial integration that highlights security posture gaps and cloud spend optimization opportunities.

**Is there an example of early results?**
A global financial services customer had over a hundred environment-specific detections in place within the first week after initial integration. The detections addressed credential access, lateral movement and persistence techniques, which its previous tool had missed entirely.